**When "skip the first block" discards the answer**

Some parsers treat the first content block of a Claude API response as thinking and take the answer from the second. That assumption grew out of extended thinking, where Claude Opus 4.6 thinks at the start of every assistant turn. Once the request uses `thinking={"type": "adaptive"}`, the same model thinks only if the request calls for it, and the thinking block can be absent. Position stops being a safe guide. In Python, filter on the type instead:

```python
answers = [block.text for block in response.content if block.type == "text"]
```

Reading by block type is a required step in migrating to adaptive thinking.